**What happened to the "Gateway" label**

A member looking for a connection labeled "Gateway" in Claude Desktop will see a different name from version 2.2553.0 of the app onward. As of Claude for Government release 2026.11.10.1, those versions display the product's own name for the connection, so the label reads "Claude for Government" where "Gateway" used to appear.